The `scripts/` directory of the claude-agent-sdk-python repository holds a set of command-line programs (CLIs) that the release workflows run. It differs from the SDK itself, which is a library and is driven through an import:

```python
import claude_agent_sdk
```

The repository's verify skill (`.claude/skills/verify/SKILL.md`) draws this distinction and says of the scripts: "Verify them by running them, not by importing them."